# Worked example: Word and PowerPoint files won't open through the local Microsoft 365 connector

An IT administrator runs Claude Desktop on 3P with the local Microsoft 365 connector, which calls Microsoft Graph straight from each user's device. A user reports that Claude finds a PowerPoint deck in search but can't read it. Word documents fail the same way.

**Step 1: Confirm what still works.** The administrator has the user try search, mail, calendar, and Teams. All four work.

**Step 2: Rule out permissions.** A permission error or a Microsoft Graph `403` from a tool would mean that a needed scope isn't consented on the Entra app registration or is excluded by the entry's explicit `scope` list. That case calls for adding the scope in both places and granting admin consent. The user sees neither error here.

**Step 3: Match the pattern.** When only Word and PowerPoint reads fail, the cause is on the network: a firewall or proxy is blocking the host that serves the PDF version of the file. The administrator adds this host pattern to the allowlist:

```
*.svc.ms
```

**Step 4: Retest.** In this example, Claude still can't read the deck. The administrator opens the proxy's log (the firewall's log serves the same purpose where a firewall does the blocking), finds the host that was blocked, and allows that host as well. The next attempt succeeds.

Deployments that set `egressProxyPacUrl`, whose script names the proxy to use for a host, have one more case to consider: Anthropic's guidance on what to do when a pinned proxy fails also applies to this symptom.